**The conversation as the unit of measurement**

Preserved thinking ties Claude's earlier reasoning to the transcript that produced it. On Claude Fable 5.2, Claude Mythos 5.2, Claude Fable 5.1, Claude Mythos 5.1, Opus 5.5+, Sonnet 5.5+ and Claude Haiku 5.5, the Claude API verifies each replayed `thinking` block against the `system` prompt, `tools` and preceding messages. In `drop_block` mode a mismatched block is discarded and reported in an `input_transformations` entry.

Those entries repeat. A stale block is rejected every time it is sent, so a ten-turn conversation edited once at turn 3 returns entries on eight responses. Eight is a count of replays; the number of breaks is one. The sound measure is therefore newly dropped blocks within each conversation.

The replay script `drop_block_probe.py` summarizes each conversation with three items:

- `first_break_turn`, where the reasoning first stopped matching;
- `distinct_dropped_blocks`, how many turns of reasoning the conversation lost;
- the patterns seen.

Two different questions are answered from this summary. The first is how widespread the problem is. A migration's baseline is the share of conversations in the test slice that have a first break, so 9 broken conversations out of 36 give a baseline of 25 percent, however many entries they generated.

The second question is which code is responsible. Here `first_break_turn` is compared against the harness, with help from a client-side digest logged on every request: hashes of the canonical `system`, the name-keyed `tools`, and `messages` up to each replayed thinking block. The request whose digest differs is the one sent after the edit, so the code that ran just before it is the place to look.